**Document tiers of the knowledge-wiki quickstart**

The knowledge-wiki quickstart in anthropics/claude-quickstarts sorts the SEC filings of its worked example, a take-private deal, into tiers. Besides the default `core`, there are four. `quickstart` has 8 short filings around the deal. `mini` has 26 filings but less text than `core`. `standard` has 37 filings. `full` has all 42 filings from the deal window, which leaves out `core`'s FY2022 annual report. A tier is chosen when fetching:

```bash
python3 fetch_data_room.py --tier=quickstart
```